**Does Anthropic run any webinars about managing engineers, as opposed to how to use its tools?**

Yes. Claude.com lists a webinar series called "Guest Lecture Series: Leadership in Engineering." Its page describes it as "Lessons on leading engineering teams, roadmap decisions, and career paths in the AI era." That gives it three subjects: how to lead a team of engineers, how to make decisions about a roadmap, and how careers develop now that AI is part of the work. The same page points to other Anthropic webinar series, such as "Build faster with Claude on Google Cloud," a technical series from Anthropic and Google Cloud for developers.